**Same "both set" message in two apps, but PHP repeats it and Ruby prints it once. Is one misconfigured?**

```text
Anthropic: ANTHROPIC_API_KEY and ANTHROPIC_AUTH_TOKEN are both set. Using ANTHROPIC_API_KEY.
```

Both behave as designed. The Anthropic PHP and Ruby SDK releases for Claude API version `2026-10-21` emit this when no credential is passed to the client and both variables are set. Ruby warns once per process, on standard error through `Kernel#warn`. PHP writes it with `error_log()` once per process, which on a web server means once per request.

In each case the API key is sent. PHP's `authToken` property is empty, and Ruby's `client.auth_token` is `nil`. Unset the variable you don't use, and the message stops.